**Can several different repositories share one set of Claude Code auto memories? I already run with a custom config directory.**

Yes, on Claude Code v2.1.234 or later. Normally the `<project>` folder that holds auto memory (Claude's self-written notes) is derived from the git repository, as in `~/.claude/projects/<project>/memory/`. If you set `CLAUDE_CODE_PROJECT_DIR_NAME` beside `CLAUDE_CONFIG_DIR`, Claude Code uses the name you supply as the `<project>` directory under `<config dir>/projects/` instead.

That name applies whichever repository you launch Claude Code in. As a result, projects launched with that config directory share one auto memory directory rather than each getting a directory derived from its own repo.